Reviewing an agent's transcripts may reveal tasks where the executor went ahead without advice that would have helped. With an Opus executor (for instance `claude-opus-4-8`) and the Claude API's advisor tool in beta, that pattern is not the norm, since Opus typically consults its advisor model about as often as it should without extra prompting. Seeing those missed consults on your own workload is the one condition for adding Anthropic's Opus checkpoint system prompt block, which is not meant to be included by default.